The task budget feature of the Claude API lets the model see a budget for its task and pace itself. Three constraints apply to integrating it. It is in beta, and not every current Claude model offers it, so availability for the chosen model should be confirmed before any wiring is done. It comes with a streaming requirement. It also has a documented floor, and a budget set beneath that minimum is rejected.